`CLAUDE_CODE_ENABLE_FUNCTION_HOOKS` is an environment variable from the early access period of Claude Code mods, the plugins whose event handlers run inside Claude Code. Claude Code v2.1.287 and later ignores it. Setting it to `0` therefore doesn't keep mods off, and mods are on by default. If you set the variable during early access, remove it.